**Q: I'm writing a thin HTTP client for vault creation. Which Anthropic-specific headers does the endpoint define, and what types are they?**

Three are defined for `POST /v1/vaults`, the Create a Vault endpoint in the Claude API's Managed Agents beta, and each one is marked optional:

- `anthropic-version` takes a string.
- `anthropic-beta` takes an array of `AnthropicBeta` values.
- `anthropic-workspace-id` takes a string.

Model `anthropic-beta` as a list in your client, since it is the only array among them. Although they are optional, Anthropic's example requests for creating a vault all send `anthropic-version: 2026-10-21` and `anthropic-beta: managed-agents-2026-04-01`. The example for Claude Platform on AWS also sends `anthropic-workspace-id`. The vault that the call creates stores credentials for agents to use during sessions.